Why did the judge give that answer a 7.2? The developer of a Claude-powered debate practice app keeps asking, because his grader prints its reasoning to the console and saves only the number. The Claude API skill's hill-climbing workflow (`/claude-api hillclimb`), which re-scores an app against a fixed eval each round, has a place for both in `results.jsonl`, the file with one row per case per repeated run. A row's `grade` may be a bool, a number, or a `{metric_id: number}` dict when there are several metrics. Beside it sits an optional `explanation`, a `{metric_id: "judge reasoning"}` dict for judge-kind metrics:

```json
{ "grade": {"pass": 1, "quality": 7.2, "verbosity": 3.0},
  "explanation": {"quality": "Cites two sources; balanced."} }
```

He saves the judge's text under the same metric id as its score, here `quality`.